A genomics lab keeps its analysis scripts on a compute server. Wen, a postdoc, copies files to her laptop for Claude to edit and then copies them back, because the app gives her no way to work on the server itself.

The lab's administrator can open that route with `sshHostAllowlist` ("SSH host allowlist"), a string array in the managed configuration of Claude Desktop on 3P (third-party), available since version 1.40609.0. It turns on SSH sessions in Code, the app's coding surface, for the listed hosts, and `*` allows any host. When it is unset, SSH sessions are off, unless the device's Claude Code managed settings list hosts.

Before listing the server, the administrator should know that the app may forward the session's inference credential to the SSH host, though no AWS sign-in or Google credentials file. With `otlpEndpoint` set, the collector endpoint and headers are added too.